A person who expected a diagram from Claude and received only text can type "show me" or "visualize this" to get one. Wording such as "draw this" or "can I see that" works too, and exact phrasing does not matter. These requests trigger one of Claude's inline visuals, which otherwise appear without any setup whenever Claude judges that a visual would help. They are available on every plan during the beta, in the Claude desktop apps and on claude.ai in a browser. Mobile is not supported yet.